**Our Claude setup runs on Google Cloud, the Anthropic managed option. What URL and credentials get me a user profile there?**

On Google Cloud (Anthropic managed), send the request to `claude.googleapis.com` and authenticate with a gcloud access token:

```bash
curl https://claude.googleapis.com/v1/projects/$ANTHROPIC_GOOGLE_CLOUD_PROJECT/locations/global/claudeOrganization/invoke/v1/user_profiles/$USER_PROFILE_ID \
    -H 'anthropic-version: 2026-10-21' \
    -H "Authorization: Bearer $(gcloud auth application-default print-access-token)"
```

The URL contains your Google Cloud project and the `global` location, and the usual Get User Profile path, `/v1/user_profiles/$USER_PROFILE_ID`, follows `claudeOrganization/invoke`. The command `gcloud auth application-default print-access-token` supplies the bearer token for the `Authorization` header. Set `USER_PROFILE_ID` to the `uprof_...` ID of the user profile, which is the record of an entity your platform serves through the API.